**Q: I'm writing an alert rule for our Claude Enterprise MCP tunnel. Should any `tls handshake failed` line in the proxy log page someone?**

Not a lone one. A single `tls handshake failed` line during a reconnect is expected. The pattern worth alerting on is the line repeating for each request, which means that Anthropic rejects the proxy's certificate. Whoever responds should check all four causes:

- The certificate authority (CA) isn't active on the tunnel.
- The route name contains an underscore, which a wildcard certificate doesn't cover.
- The server certificate has expired.
- Your own certificate misses a requirement.